With orchestration mode on, `claude-opus-5-6` is expected to move through three stages on a substantive task in the Claude API's Python example. First it scouts, running a few bash commands to learn about the work. Next it dispatches the Workflow tool, which starts parallel subagents, and it does so without a user request to fan out. Last it synthesizes the subagent reports into one final answer. The fan-out multiplies token usage, and the bash commands execute on your machine without a sandbox.